**`.backend(BedrockBackend.fromEnv())` in Java**

`.backend(BedrockBackend.fromEnv())` is the step on `AnthropicOkHttpClient.builder()` that points the Java SDK at Claude on Amazon Bedrock (`bedrock-runtime`), using the default AWS credential provider chain. The `us.` prefix passed to `.model(...)` then selects the US regional endpoint (CRIS):

```java
import com.anthropic.bedrock.backends.BedrockBackend;
import com.anthropic.client.AnthropicClient;
import com.anthropic.client.okhttp.AnthropicOkHttpClient;
import com.anthropic.models.messages.MessageCreateParams;

void main() {
    AnthropicClient client = AnthropicOkHttpClient.builder()
        .backend(BedrockBackend.fromEnv())
        .build();

    var message = client
        .messages()
        .create(
            MessageCreateParams.builder()
                .model("us.anthropic.claude-opus-4-6-v1")
                .maxTokens(256)
                .addUserMessage("Hello, world")
                .build()
        );
}
```

API version `2026-10-21`, the latest SDK's default, is unsupported on Bedrock by models numbered 4.6 or lower and can produce a 400 error. Pin an earlier SDK version for them.